**Q: My link checker groups URLs by host. On the Claude Platform "Model cards" page, do all the cards point at www.anthropic.com?**

All but one. The exception is the Claude Haiku 3.5 and Sonnet 3.5 System Card, Anthropic's detailed documentation of Claude Haiku 3.5 and Claude Sonnet 3.5. Its link goes directly to a PDF file on `www-cdn.anthropic.com`:

https://www-cdn.anthropic.com/c7822cdc35ad788ec87e14b3a9d45010f1f86c38.pdf

No other card on that page (https://platform.claude.com/docs/en/resources/overview) links straight to a PDF on that host. The remaining links use `www.anthropic.com` and end in `system-card` or `model-card`. The PDF's filename contains no model name or version, so you can't work it out from the card's title. Store that URL verbatim and add the second host to your checker.